**Image block in a system message won't compile in TypeScript**

Bumped `@anthropic-ai/sdk` to v1. Most of our messages build fine, but one with `role: "system"` and an image block errors. How is the system type different?

**Answer:** In the Anthropic TypeScript SDK v1, `MessageParam` is a union of per-role types, and the system type is the odd one out. Its `content` is a string or text blocks, plus `tool_addition` and `tool_removal` blocks in `beta`, so an image block there no longer compiles. In `beta`, it's also the only type with `clear_at` and `output_config`, and its `content` is optional. Your other messages pass because only the types changed, and a literal naming its role, like `{ role: "user", content: "Hello, Claude" }`, type-checks as it did.